**Where a marketplace mod's errors go**

A mod installed from a marketplace usually runs in an ordinary interactive Claude Code session, meaning one that isn't hot-reloading a plugin directory. For sessions of that kind, the line that names a failing, skipped, or refused mod is sent to the debug log. To have a debug log to read, launch the session with the debug flag:

```bash
claude --debug
```

Then search the log for the mod's name.